A genealogy tool wraps its record-transcription step in a span named "transcribe_letter", and the maintainer wants the Claude call to appear inside that step as a child. A span is OpenTelemetry's record of one timed operation. For the Anthropic TypeScript SDK, the piece that lets SDK spans nest under the application's spans is the context manager, and registering it takes one line:

```typescript
import { context } from "@opentelemetry/api";
import { AsyncLocalStorageContextManager } from "@opentelemetry/context-async-hooks";

context.setGlobalContextManager(new AsyncLocalStorageContextManager());
```

The class comes from `@opentelemetry/context-async-hooks`, while `context` comes from `@opentelemetry/api`. This registration is its own step, next to `trace.setGlobalTracerProvider(provider)` and `propagation.setGlobalPropagator(...)`. With it in place, the tool calls the SDK from inside `tracer.startActiveSpan("transcribe_letter", ...)`, and its span contains the SDK span.